**Bundled or external scripts in an in-chat interface**

A developer shipping an interactive interface from a Model Context Protocol (MCP) server has two ways to supply its code. The simple and common way is to package the JavaScript and CSS with the HTML page, so the host application gets everything when it fetches the page from the server. The other way is to pull scripts and resources from external origins, which are listed in `_meta.ui.csp`. In MCP Apps, the fetched item holding this HTML page is called the UI resource.